A text document kept at a path inside a Claude API memory store is called a memory. When the beta Create a Memory endpoint sends one back, the JSON can be recognized by the field `"type": "memory"`, which appears alongside fields such as `id`, `path` and `content`. The name of this object type in the API is `BetaManagedAgentsMemory`.